More vulnerabilities caught, and better results at reproducing and fixing them, are the improvements that Anthropic claimed over its own previous models in an announcement dated November 30, 2026. The announcement concerned cyber defense for verified U.S. public sector security teams in AWS GovCloud (US). The model that Anthropic credited with these gains was Claude Mythos 5.2.